A city council routes residents' emails to five departments using a classifier built on the Claude API. The contractor's slide announces 84% accuracy, and nobody in the room can tell whether that is impressive.

The missing context is class balance, or how the test cases are spread across the labels. For a classification-style eval, the label distribution should be checked, and the majority-class baseline should be reported alongside the model's score. That baseline is the score obtained by always answering with the most common label.

A count of the labels shows that 80 of every 100 test emails belong to waste collection. A rule that sends everything to waste collection therefore scores 80%. The slide should show both figures, 84% for the classifier and 80% for the majority-class baseline, so the council sees the four-point margin.